**Questions a legal technology lead might ask before fine-tuning Claude**

*Which platform supports it?*
Only Amazon Bedrock offers fine-tuning of Claude at present. A plan that depends on a fine-tuned Claude model therefore depends on Bedrock.

*What is fine-tuning for?*
It is an advanced way to get better summaries. Claude is trained on a custom dataset built around a team's particular legal summarization needs, and so adapts to that use case.

*What changes inside the model?*
Retraining on the curated dataset adjusts the model's weights and parameters. The aim is a model that fits the requirements of a given legal domain and summarizes documents to the team's standards.

*What goes into the dataset?*
The team compiles the cases where Claude's summaries fell short. Each should include the original legal document together with a summary the team has corrected. That pairing is how Claude learns the behavior the team wants.

*Can the project be closed after the first training run?*
Fine-tuning is not a one-time process. As Claude keeps producing summaries, the team can add fresh examples in which it underperformed. Repeating that feedback loop refines the model until it is highly specialized for the team's legal summarization work.

*Reviewers also want to verify what a summary claims. Where is that covered?*
Claude can be prompted to include citations for the legal points it references, which makes a summary easier for legal professionals to check. The Citations recipe in the Claude Cookbook (https://platform.claude.com/cookbook/misc-using-citations) gives guidance on ensuring the accuracy and explainability of information.